**What exactly does Anthropic verify on our own storage, and when?**

*New to Enterprise Frontier Safeguards. I'd like to know which checks run without me triggering them.*

There are two occasions. Anthropic checks a customer-owned bucket before a workspace first uses it. It also runs a check once a day on every bucket that a workspace uses and on every bucket shown as **Draining**, the status for a bucket that a workspace used earlier and none uses now.

That daily check has a blind spot worth noting in your plans for Enterprise Frontier Safeguards (EFS), which is in beta: it can pass while the bucket's IAM roles for Transcripts and Safety Cases are failing. A passed check therefore doesn't confirm that those particular roles work.